**Worked Examples: Two Hybrid Designs Traced Step by Step**

Anthropic's Building Effective AI Agents guide tells teams that the simple agent architecture patterns do not bind them. Provided that business needs justify the extra complexity, it says, combining patterns strategically "can unlock capabilities that single approaches cannot achieve." Two illustrative examples from the guide show such combinations.

**Example 1: Financial risk assessment**

The pattern is "hierarchical systems with parallel processing." It joins a hierarchy, in which a supervisor agent delegates to specialist agents, with parallel workflows that those specialists coordinate.

1. A financial risk assessment supervisor sits at the top.
2. It delegates to credit, market, and operational risk agents.
3. Each of those three agents runs parallel analyses inside its own domain.

**Example 2: Customer service**

The pattern is "sequential workflows with dynamic routing." It starts from a linear process and lets intermediate results decide which type of agent is invoked.

1. The workflow opens with classification of the customer's issue.
2. Issue complexity determines the route.
3. One route leads to a simple resolution agent, and the other leads to a complex multi-agent research team.

**What each example combines**

In the risk example, work is divided by domain, and the parallel activity takes place beneath the supervisor at the specialist level. In the customer service example, work is divided by complexity, and each issue goes to one of two destinations after the classification step.